A new analyst has asked Graham for the setup that makes Claude write his variance commentary so consistently. Graham was about to email a ZIP file with installation notes.

His setup is a skill, a workflow he created for Claude, and on Team and Enterprise plans he can share it directly:

1. Go to Customize > Skills.
2. Find the skill he created.
3. Click the three-dot menu (...) next to it and select "Share."
4. Choose specific people by entering names or emails, or choose a group.
5. Click "Share."

For one analyst, Graham enters her email. To reach the whole finance department at once, he could pick a group that the organization has already set up, but group sharing is for Enterprise plans only and requires the "Share with groups" toggle. The "Share" button itself appears only after an owner has enabled at least one sharing toggle.